# Test plan for a client that answers custom tool calls with Managed Agents async tools

The client serves a Claude Managed Agents session created with async tools, in which the agent and the scripts it starts keep making calls while others are open. The Python client tracks which custom tool calls already have a result:

```python
closed: set[str] = set()

def note_result(event) -> None:
    if event.type == "user.custom_tool_result":
        closed.add(event.custom_tool_use_id)
```

| Case | Expected behavior |
|---|---|
| A `user.interrupt` lands mid-call | The server ends the script, writes an error result and ignores the later answer. The tool checks `closed` before its irreversible step, because its code is still running. |
| The tool is removed from the primary thread's agent while a call waits | The server closes the call and the script continues. |
| A subagent call's result arrives before the call event | The client doesn't start the call. It also skips calls whose thread has terminated. |
| A result appears before the client sends one | The client treats it as foreign and never as approval. A script with a credential that the API accepts can send results, and the call ID doesn't identify the author of a later one. |
| The stream drops while the session is `running` | The client finds waiting calls in the event history, since the latest idle might omit them. Handled event IDs prevent a second start. |
| The process restarts | In-memory IDs are gone and the history includes answered calls, so the client consults its own record before starting anything. |
| A recorded call's work was lost | The client sends an error result stating that the outcome is unknown. If the result becomes available instead, it sends that. |

On a self-hosted worker, add a case confirming that the action has its own guard, since the worker can still run a closed call.